**I set a Bedrock token and region for `ant`, yet I suspect the call isn't going to AWS. What could redirect it?**

Several settings take precedence over the region and can send the request elsewhere: `ANTHROPIC_API_KEY`, `ANTHROPIC_AUTH_TOKEN`, an `ant` profile (`--profile` or `ANTHROPIC_PROFILE`), Workload Identity Federation variables, and settings for other cloud platforms. Leave them all unset, then send the bearer-token request to Claude on Amazon Bedrock:

```bash
AWS_BEARER_TOKEN_BEDROCK="your-bearer-token" \
  ANTHROPIC_BEDROCK_REGION=us-west-2 \
  ant messages create \
    --model us.anthropic.claude-opus-5-6 \
    --max-tokens 1024 \
    --message '{role: user, content: "Hello!"}'
```

Run `ant auth status` with the same region and check that the `Bedrock` row shows `(active)`. Claude Opus 5.6 is a Covered Model, so meet its data retention requirement first. Models numbered 4.6 or lower don't support the CLI's default API version, `2026-10-21`, on Bedrock.